`$.fs.remove`, `$.fs.rename` and `$.fs.copy`, under Claude Code's `hipaa-default` mod for HIPAA organizations, are checked as `$.fs.write` of each path they change and `$.fs.read` of the one they read. Where a `Bash` or `PowerShell` rule is set, they are then checked as `$.process.run` of `rm` and `rmdir`, `mv` or `cp`, and a non-UTF-8 `$.fs.write` also meets those rules as a `tee` line with its path. Core's Git answer to `$.vcs.diff` counts as `$.process.run` of `git diff`, `$.fs.list` of each folder down to a named file and `$.fs.read` of a patched one. An opened web page counts as `$.process.run` of its opener with the URL.